**Q: What's inside `spend_summary` on a spend limit increase request? Just a total?**

More than a total. In Anthropic's example response for the Claude API's beta Get Spend Limit Increase Request endpoint, `spend_summary` holds nine fields: `actor`, `amount`, `auto_raise`, `currency`, `period`, `period_to_date_spend`, `scope`, `source` and `spend_limit_id`. Of these, `actor`, `auto_raise`, `scope` and `source` are nested objects, while the remaining five are strings, for example `"period": "daily"` and `"currency": "USD"`. While a request is `pending`, the endpoint returns this summary live, covering the requester at the request's period. You reach it with `GET /v1/organizations/spend_limit_increase_requests/{spend_limit_increase_request_id}`.